**Side by side: rotating a vault credential and rotating a repository token**

Two kinds of secret can change during the life of a Claude Managed Agents integration. One is an MCP OAuth credential, kept in a vault. The other is the GitHub token on a repository that a session has mounted as a resource. The Go SDK rotates each through its own `Update` method under `client.Beta`.

After an OAuth token refresh, send the new values to the credential:

```go
_, err = client.Beta.Vaults.Credentials.Update(ctx, credential.ID, anthropic.BetaVaultCredentialUpdateParams{
    VaultID: vault.ID,
    Auth: anthropic.BetaVaultCredentialUpdateParamsAuthUnion{
        OfMCPOAuth: &anthropic.BetaManagedAgentsMCPOAuthUpdateParams{
            AccessToken: anthropic.String("xoxp-new-..."),
            ExpiresAt:   anthropic.Time(time.Date(2026, time.May, 15, 0, 0, 0, 0, time.UTC)),
            Refresh: anthropic.BetaManagedAgentsMCPOAuthRefreshUpdateParams{
                RefreshToken: anthropic.String("xoxe-1-new-..."),
            },
        },
    },
})
```

Both tokens are wrapped in `anthropic.String` here, and `ExpiresAt` keeps the `anthropic.Time(...)` form that it has at creation.

A repository token needs a lookup first, because the update is addressed to the resource's ID:

```go
listed, err := client.Beta.Sessions.Resources.List(ctx, session.ID, anthropic.BetaSessionResourceListParams{})
if err != nil {
    panic(err)
}
_, err = client.Beta.Sessions.Resources.Update(ctx, listed.Data[0].ID, anthropic.BetaSessionResourceUpdateParams{
    SessionID:          session.ID,
    AuthorizationToken: "ghp_your_new_github_token",
})
```

What the two updates share is their addressing. The object being changed supplies the positional ID, while its owner moves into the params struct as `VaultID` or `SessionID`. `Resources.List` works the other way and takes `session.ID` positionally, just as `Credentials.New` takes `vault.ID`. They differ in payload: the credential update nests its tokens inside an auth union, and the resource update sets `AuthorizationToken` as a plain top-level string.